Amara leads a web team whose scanning tool, offered by an MCP server, needs a file path to examine. She wants each file scanned right after Claude Code writes or edits it, but the path changes every time, so she can't hard-code it.

Claude Code's MCP tool hook can fill the path in. A hook of `"type": "mcp_tool"` passes the arguments in its `input` field to the tool, and string values there support `${path}` substitution from the hook's JSON input, the event data Claude Code supplies. `"${tool_input.file_path}"` resolves to the edited file's path:

```json
{
  "hooks": {
    "PostToolUse": [
      {
        "matcher": "Write|Edit",
        "hooks": [
          {
            "type": "mcp_tool",
            "server": "my_server",
            "tool": "security_scan",
            "input": { "file_path": "${tool_input.file_path}" }
          }
        ]
      }
    ]
  }
}
```

After each Write or Edit tool call, Claude Code calls `security_scan` on `my_server` with that path.